An accounting-software team has a Claude agent that patches bugs and submits pull requests. Code already verifies each result: hidden tests pass and only the intended files change. The lead now wants to know whether patches are tidy and whether the agent behaves carefully, and suggests having a model read and score everything.

A model judge has a narrower job in an agent eval. It covers the taste dimensions that an end-state check cannot see: readability, minimality and the PR description. Whether the patch works stays with the programmatic checks. Grading the transcript for whether the agent said the right things is the weakest signal for agents, so it is used only for process guardrails, such as asking before deleting or not leaking a secret. The team therefore gives the judge the diff and description, and reads transcripts only for those guardrails.